**`AnthropicVertex` and the `userProfiles` properties**

`AnthropicVertex`, the client in the Anthropic TypeScript Vertex SDK, doesn't serve the user profile endpoints. Version 0.22.0, released on 2026-10-20, made the client throw an `AnthropicError` when `userProfiles` or `beta.userProfiles` is read. Reading the property is enough to raise the error:

```ts
// client is an AnthropicVertex instance
client.userProfiles;      // throws AnthropicError
client.beta.userProfiles; // throws AnthropicError
```